**An Admin API key does not work for listing service accounts**

Holding an Admin API key is not enough to list an organization's service accounts through the Claude API, since that kind of key is not an accepted credential for the call. What the request needs instead is an OAuth access token, and specifically one granted the `org:admin` scope. This requirement applies to `GET /v1/organizations/service_accounts`, the operation called List Service Accounts, which returns the service accounts in the caller's organization.